**The `jwt-bearer` grant for verifying EKS federation**

`urn:ietf:params:oauth:grant-type:jwt-bearer` is the `grant_type` sent when exchanging a projected token directly to verify Workload Identity Federation (WIF) from inside an Amazon EKS pod. The JSON body is posted to `https://api.anthropic.com/v1/oauth/token` on the Claude API. Its `assertion` holds the contents of the projected token file, and four IDs complete the request:

```json
{
  "grant_type": "urn:ietf:params:oauth:grant-type:jwt-bearer",
  "assertion": "<contents of the projected token file>",
  "federation_rule_id": "fdrl_...",
  "organization_id": "00000000-0000-0000-0000-000000000000",
  "service_account_id": "svac_...",
  "workspace_id": "wrkspc_..."
}
```